# Design Note: Whose Account Is Claude Tag Running On?

Claude Tag (Claude in Slack, for Team and Enterprise plans) treats a channel and a one-to-one direct message differently. The difference decides who pays and whose setup is in effect.

**A channel is the organization's space.** Every person in a channel that Claude has been added to can give it a task, and the organization pays for the work. The person asking is not billed. If Claude is missing from a channel because Claude Tag hasn't been set up, an Owner in the Claude organization is the one who runs setup.

**A one-to-one DM belongs to the sender.** For a member who has connected a Claude account, Claude runs on that member's claude.ai account in place of any channel's setup. The seat's ordinary usage limits govern the conversation. The organization's usage balance, the amount an Owner funds for usage-billed Slack work, is untouched, and the spend limit that caps Claude Tag's use of that balance has no effect on the DM. An exception covers members who haven't connected an account: for a limited time, their DMs can draw from the balance.

**Personal connectors cross the line in a narrow way.** In a channel, Claude can use the connectors on a member's own claude.ai account, but only after that member allows it and for that member's own requests.

**The control for DMs is a switch.** Lowering the spend limit does not restrain DMs from connected members. An Owner who doesn't want direct messages can turn them off for the whole organization.